`environment_variable` is the vault credential type in Claude Managed Agents (beta) that puts an opaque placeholder in the sandbox under the variable's name. Any code reading that variable gets the placeholder. The real secret replaces it at egress, when an outbound request leaves the sandbox. The type therefore fits clients that copy the value verbatim into a request, provided it lands in a part of the request (headers or body) that the credential's `injection_location` enables. Self-hosted sandboxes do not yet support this credential type.